The `any` type of `tool_choice`, used with `"disable_parallel_tool_use": True`, makes Claude Opus 5 call exactly one tool. Claude Opus 5 supports forced tool use, which this type requires. A model without forced tool use responds to `any` with a 400 error. With the Claude Python SDK, where `tools` and `messages` are the usual tool definitions and conversation:

```python
client = Anthropic()

response = client.messages.create(
    model="claude-opus-5",
    max_tokens=1024,
    tools=tools,
    tool_choice={"type": "any", "disable_parallel_tool_use": True},
    messages=messages,
)
print(response.content)
```